**Subagents with preloaded skills**

Subagents with preloaded skills in Claude Code receive the full content of those skills at startup, injected into the subagent's context. A regular Claude Code session handles skills another way: it loads skill descriptions so Claude knows what's available, and the full content of a skill's `SKILL.md` loads only when the skill is invoked. A skill with `disable-model-invocation: true` in its frontmatter doesn't have its description in context.